**Decision guide: who receives a flagged invention**

The `/ip-legal:invention-intake` skill in the ip-legal plugin of Anthropic's claude-for-legal repository screens invention disclosures without concluding that anything is patentable. Several findings tell Claude to flag the matter or pass it to someone else. Verdicts are ✓ (clear), 🟡 (flagged) and 🔴 (red flag).

**Is the § 101 eligibility question close?** Mark it 🟡 and write "§ 101 — route to specialist for Alice/Mayo analysis." A non-specialist, the skill says, should not make that call.

**Is the invention biotech or diagnostic?** Flag § 101 in two further situations. One is a claim reciting a natural correlation, of the form "if level of X is above Y, patient has Z." The other is a claim reciting a naturally occurring substance, like an isolated gene or a natural product, with no significant human modification.

**Was it publicly disclosed within the last 12 months?** Mark it 🟡, "clock is running." The US one-year clock is under way and foreign rights may already be lost. Treat it as urgent, confirm the date of disclosure and route to filing immediately.

**Did a customer or external party see it, even under a nondisclosure agreement (NDA)?** Flag the specifics for the prosecution team. Demonstrations and named-party betas under NDA are usually not "public" for § 102 purposes, and neither are internal use or unsubmitted draft papers, but the facts govern.

**Would a competitor's infringement be hard to see?** Server-side algorithms lacking an observable output pattern, internal manufacturing processes, data-pipeline or analytics methods within a competitor's infrastructure, and ML training data composition or techniques all draw a 🔴. Flag the patent-vs-trade-secret decision, framed as "should we patent it if we could," and send it to the person whom the team's practice profile names as owner of trade-secret classification decisions.